Nested skills are permitted by SEP-2640, the MCP Skills Extension created on 2026-04-23: a `SKILL.md` MAY appear in a descendant directory of another Agent Skill. A nested skill is subject to the same rules as any other skill served over MCP. Its directory name is its `name`, and the path of the enclosing skill becomes part of its organizational prefix, meaning the server-chosen URI segments that come before the skill name.